The endpoint URL that Claude Desktop on 3P (third-party) uses for Azure AI Foundry is constructed from the name of the Foundry resource. An administrator supplies that name as a string in the setting that the app calls "Azure AI Foundry resource name". The setting has been supported since Claude Desktop version 1.2581.0, and the managed-configuration key behind it is `inferenceFoundryResource`.